A platform engineer rolling Claude Code out to his team searches for the switch that enables reuse of earlier requests and can't find one. He also wants to tell colleagues what causes sudden cost spikes.

No switch exists. Claude Code manages the prompt cache, the server's stored state for the repeated beginning of a request, on every request. Users can break it, though, according to Lydia Hallie's article of August 14, 2026.

The cache must match from the very start of the request forward, and requests always go out in this order:

1. tool definitions
2. the system prompt
3. the conversation, with `CLAUDE.md` at its front

If anything in that prefix changes, everything behind it gets prefilled, or processed as fresh input, again. A tool result appended to the end of the conversation is the ideal case, since nothing is behind it.